The Wix connector lets a user run a business "all just by asking the chat", in the words of its Claude marketplace listing. The listing names five kinds of work: selling products and taking payments, scheduling appointments, managing events, keeping track of customers, and updating content and forms. It says this work happens in the same place where the website is created or published.